**Failing over to a backup project mid-answer**

A hotel chain's concierge bot runs in two Google Cloud projects, one primary and one standby. When the primary gets busy, a router sends the follow-up call for a half-written itinerary to the standby, and the developer wonders whether that is allowed.

The bot relies on Resumable Messages, a beta feature (header `resumption-2026-10-08`) whose resumption token lets a later request continue a paused turn. Normally, only the organization and workspace that received a token can use it. On Claude Models on Google Cloud (Google managed), the Google Cloud project fills both of those roles, so the standby project falls outside the token's scope.

The router should record which project returned each token and pin the resuming request to it. New turns can still go to either project. The token expires 24 hours after the response that returned it.